`getSendUser()`, `getSpeakerName()`, `Send()` and `GetVideoPipe()->getVideoStatus()` are the Zoom Video SDK 2.4.12 forms of four calls, as listed by the Zoom plugin's video-sdk/linux skill. They replace `message->getSenderUser()`, `info->getSpeaker()`, `sender->send()` and `user->getVideoStatus()` respectively. `getSpeakerName()` returns a `const zchar_t*` directly, and `Send()` has a capital S. Since signatures change from version to version, the skill says to verify these against current SDK headers.

| Before | SDK 2.4.12 |
|---|---|
| `message->getSenderUser()` | `message->getSendUser()` |
| `info->getSpeaker()` | `info->getSpeakerName()` |
| `sender->send()` | `sender->Send()` |
| `user->getVideoStatus()` | `user->GetVideoPipe()->getVideoStatus()` |